Kwame's gateway already authorizes Claude by organization ID and agent ID. He tried writing the same conditions into an AWS trust policy and couldn't get them to work.

Which claims of Claude Tag's identity token a verifier can use under Federated agent access depends on the destination:

- **Gateway or authorization server:** reads every claim, so it may use `tenant` (the Claude organization ID) and `agent_id` instead of `sub`, since they repeat the subject's two parts.
- **AWS trust policy:** matches on `sub` and `aud` only.
- **Google Cloud attribute condition:** can read `sub` or `tenant`.

For AWS, Kwame matches on `sub`, either the exact subjects of his agents or at minimum his organization's **Subject prefix**. Matching `aud` alone won't do, because every organization's AWS tokens share `sts.amazonaws.com`.